Pointing a Helm-deployed MCP tunnel in Claude Enterprise at a forward proxy means adding the same entry twice, once for the setup component and once for the tunnel client:

```yaml
- {name: HTTPS_PROXY, value: "http://proxy.example.corp:3128"}
```

On a running stack under Argo CD, automated sync stays off until the outcome is checked. Merge the entry into `values.yaml` under existing keys where they are present, `tunnel` for example. The two destinations are `tunnel.client.extraEnv` and `setup.extraEnv`.